**I moved most of my CLAUDE.md into imported files so Claude only reads them when needed. That saves context, doesn't it?**

It doesn't. Imports in Claude Code's CLAUDE.md are not loaded on demand. An import is a line made of `@` plus a file path, like this:

```
@.claude/conventions/testing.md
```

When Claude Code launches, Claude expands each imported file inline, at the spot where the line appears. Everything you moved out is still loaded up front, so the amount of context Claude has to read is not reduced.

What imports do give you is tidiness: a long file becomes several organized pieces. If the real aim is less text competing for Claude's attention, shorten the content itself by deleting lines you can't justify and moving hard rules into hooks.